**How do I pull the attachments, events and survey for one engagement in Zoom Contact Center?**

Each has its own GET request beneath the engagement's path, so you need the `{engagementId}` first:

```
GET /contact_center/engagements/{engagementId}/attachments   ListAttachments
GET /contact_center/engagements/{engagementId}/events        getEngagementEvents
GET /contact_center/engagements/{engagementId}/survey        getEngagementSurvey
```

`ListAttachments` gets the engagement's attachments, `getEngagementEvents` gets its events, and `getEngagementSurvey` gets its survey. Note that `survey` is singular in the path while the other two are plural. The Contact Center reference in the partner-built Zoom plugin for Claude lists all three under the Engagements tag and advises checking each operation's API Hub page for exact scopes before implementation.